Launching an app, running a smoke doctor check, exercising features over e2e mcp or through tests, and keeping evidence are tasks that the E2e plugin's Claude marketplace listing says any coding agent can perform with a generated verify-<app> skill and feature map. The skill is local to the project, and both are built on top of e2e. The part of the E2e plugin that generates them is create-verification-skill.